**Q: Sort options for listing compliance chats? I want one user's chats ordered by last update.**

The `order_by` parameter of the Claude API's `GET /v1/compliance/apps/chats` takes two values. `created_at`, the default, sorts by chat creation time, and `updated_at` sorts by last update time.

The combination you want is not available. `order_by=updated_at` is supported only for org-wide queries, which are requests that omit `user_ids[]`, and a request that has both is rejected. You can either list that user's chats in creation order or drop the user filter and sort the org-wide list by update time:

```http
GET /v1/compliance/apps/chats?user_ids[]=USER_ID
GET /v1/compliance/apps/chats?order_by=updated_at
```

Both orders run ascending in time.